Staff at an architecture studio chat in claude.ai under Claude Enterprise, and the IT lead asks what records of Anthropic employee views will appear once the studio connects its own encryption key. The studio doesn't offer Enterprise Frontier Safeguards to customers and isn't on Claude Platform, Claude Platform on AWS, or Claude Models on Google Cloud (Anthropic managed), so neither earlier case fits. Under the Claude Enterprise case, attaching a customer-managed encryption key (CMEK) turns on Access Transparency for the whole organization. The limit is important here: content in claude.ai isn't covered, so the staff chats produce no such records. The studio's sister engineering firm, a separate organization under the same parent organization, is unaffected. Attaching a key never turns on Access Transparency for other organizations under a parent.